**What Claude's sensitivity label block doesn't cover**

Claude's sensitivity label block, announced by Anthropic on November 18, 2026 as an Enterprise public beta, stops Claude on a best-effort basis from reading the content of Microsoft 365 files and email with chosen Microsoft Purview labels. It doesn't cover Teams messages, calendar events, transcripts, or SharePoint pages. File listings and search can also still show a blocked file's name, or a blocked email's subject, sender, and date.